**Q: We'll never use customers' access tokens with Linked billing. Can we skip choosing a workspace for the app?**

You can't skip it. Each new OAuth app for Linked billing (beta, Claude API) needs a default workspace, whether or not you ever use those tokens. The default workspace is the single workspace in your own organization where requests made with a customer's access token run. It's stored as the app's `connection_token_workspace_id` setting. Even a back end that bills only with its operator service account's credential depends on it, because the final linking step, which exchanges a one-time code for a connection to the customer's organization, fails with `unauthorized_client` when no default workspace is set.